**Q: Claude Agent SDK: where do MCP server definitions go? Code or config?**

Either one works. The Claude Agent SDK gives you two places to configure Model Context Protocol (MCP) servers, the servers that supply external tools to your agent.

The first is in code, when you call `query()`. In TypeScript you pass the `mcpServers` option. In Python you set `mcp_servers` on `ClaudeAgentOptions`.

The second is a `.mcp.json` file at your project root, loaded via `settingSources`. It loads when the `project` setting source is enabled, which is the case for default `query()` options. If you set `settingSources` explicitly, include `"project"`.

Both of these configure the Agent SDK. Adding servers to the Claude Code CLI so that they load in every project is a separate matter, handled by MCP installation scopes.